Starting from Claude Haiku 4.5, a move to Claude Sonnet 5.6 on the Messages API brings always-on thinking: the model thinks even in requests that don't ask for it. Several settings return errors on Claude Sonnet 5.6, namely thinking budgets, sampling parameters such as `temperature`, prefill (a prefilled assistant turn at the end of `messages`), and forced tool use. Cost changes in two ways compared with Claude Haiku 4.5: the price per token is higher, and the same text produces about 30 percent more tokens.